**Clearing the `overridden` warning caused by `sandbox.excludedCommands`**

The `overridden` warning appears in a Claude Desktop SSH remote session, with `sshHostSandboxUnavailable` set to `refuse`, where Claude Code on the host reports entries in `sandbox.excludedCommands`, its list of commands that the sandbox doesn't cover. To clear it, delete the entries in two places:

1. The SSH user's `~/.claude/settings.json` on the host.
2. The Claude Code managed settings that apply on that host.

Changing `parentSettingsBehavior` to `"merge"` is not a fix for this warning.